An empty bucket shortly after setup may only mean that new objects haven't appeared yet, since they can be slow to arrive. The customer is the one watching, because the bucket is theirs. What they're looking for is proof that the attach worked on Amazon S3, or that objects are landing on Google Cloud Storage. The company on Claude Platform produces those Enterprise Frontier Safeguards objects by sending test requests, each with the customer's user profile ID, through the linked workspace ahead of live traffic.